**Per-call `durations` compared with task Duration**

The `durations` list in the Claude Cookbook "Tool evaluation" sample report (Python notebook, September 10, 2025, model set to `claude-sonnet-4-6`) records one timing for each call to a tool. For the sample calculator tool, each value was roughly 0.0001, such as `8.916854858398438e-05` or `0.0001010894775390625`. The Duration field for the whole task was far larger: about 20 to 38 seconds for the sphere, standard deviation and pH tasks. Running the calculator itself made up a negligible part of each task's time.